**Questions and Answers: What Support Keeps and What It Hands Off**

These answers describe the ticket-triage skill, which guides Claude in sorting support tickets. It belongs to the customer-support plugin in Anthropic's knowledge-work-plugins repository.

*What are Tier 1 and Tier 2?*
Tier 1 is frontline support, and it receives password resets, billing inquiries, how-to questions and known issues with documented solutions. Tier 2 is senior support, and it receives account issues, integration troubleshooting, complex configuration and bugs requiring investigation.

*Does every billing ticket go to Billing/Finance?*
No. An ordinary billing inquiry is routed to Tier 1. Billing/Finance is for refund requests, contract disputes and complex billing adjustments.

*Which tickets go to the Security team?*
The routing rules send it vulnerability reports, data access concerns and compliance questions.

*What does a customer hear after asking for a new capability?*
The skill supplies this initial template, with bracketed parts to be filled in:

```
Thank you for this suggestion — I can see why [capability]
would be valuable for your workflow.

I've documented this and shared it with our product team.
While I can't commit to a specific timeline, your feedback
directly informs our roadmap priorities.

[If alternative exists: "In the meantime, you might find
[alternative] helpful for achieving something similar."]
```

*Does that reply promise a delivery date?*
It explicitly declines to commit to a timeline. It acknowledges the capability's value, confirms that the request was documented and shared with the product team, and mentions an alternative only if one exists.